**We removed a channel from Claude Tag and Claude is answering there again. Bug?**

I destroyed the Terraform resource for the channel specifically so that Claude would stop.

**Answer:** That is expected. Once a Slack channel is removed from Claude Tag, it inherits whether Claude is on, for example from the workspace's value, so Claude can return. Removal also irreversibly deletes the channel's settings, sessions and memory. When the only goal is turning Claude off, keep the channel resource and set `enabled = false`:

```hcl
resource "anthropic_beta_claude_tag_slack_channel" "incidents" {
  slack = {
    workspace_id = "T01ABCD2EFG"
    channel_id   = "C0123456789"
  }

  settings = {
    enabled = false
  }
}
```

Leave in `settings` anything else that you want stored, because Terraform clears omitted settings except the channel's reply mode. The Claude Tag API is in beta, for Claude Enterprise organizations only.